**Q: If I push a config change while people have chats and tasks open in Claude Desktop, what happens to them?**

Their next message usually restarts Claude Code and continues. Claude Desktop v18.19841.1 (2026-12-01) introduced this for third-party (3P) deployments, and it covers open chats, tasks and local Code sessions. The triggers are a change to Desktop's configuration, to Claude Code's managed settings, or to `managed-mcp.json`. A plugin change has the same effect, though for Code it does so only on macOS.

A task's background work can end when the restart happens, so consider the timing of a change if people have such work running.